A risk officer writes the same style of summary every day, documents each time a limit is crossed, and runs through hypothetical situations on request. She worries that the paperwork crowds out the real question of what deserves the firm's attention. In Anthropic's guide "The AI investment firm," her role falls under the middle-office risk management seat. Claude takes on daily commentary, breach notes and scenarios. Deciding which risks matter and when to escalate stays with the team. Anthropic frames the division as routine work going to Claude and judgment remaining with people, so the risk officer still decides what is serious and when to raise it, while Claude produces the commentary, notes and scenarios.